Unrestricted host access for shell commands in Claude Cowork tasks comes from the widest allowlist value, provided your organization hasn't applied the HIPAA configuration. On an individual plan, open **Settings > Capabilities**, click **Manage** next to **Allowed websites**, and set **Which sites to allow** to **Any website**. On Team and Enterprise plans, it's the admin who sets **Domain allowlist** to **All domains** in **Organization settings > Capabilities**.